A tool call interrupted by the 1-hour limit, which stops a self-hosted Claude Managed Agents sandbox on Kubernetes or Docker Compose after about 1 hour, does not resume where it left off. In the new sandbox it runs again from the start, unless your client approved the call, in which case it returns an error. For long turns, have the agent upload or push work as it goes, and avoid commands that cause harm if they run twice.